# Pre-deployment questions for `forceLoginOrgUUID` in the Claude Desktop policy

The Claude Desktop policy is the device management configuration for the desktop app. Its `forceLoginOrgUUID` key limits which claude.ai organizations can sign in. Answer these questions before rolling it out.

**Is the app new enough?** The key works on Claude Desktop v1.2581.0 or later.

**Which ID goes in?** Use the claude.ai organization ID displayed in claude.ai admin settings. Claude Code's setting of the same name takes the identical value.

**Is the ID a Claude Console organization's?** Then stop. Deploying `forceLoginOrgUUID` on its own with a Console organization's ID locks your people out of Claude Desktop.

**Isn't the key in Claude Code's managed settings enough?** No. When `forceLoginMethod` and `forceLoginOrgUUID` exist only there, developers who already use a Claude API key or a Claude Console account in Claude Desktop can go on running Code tab sessions with those credentials. Requiring your claude.ai organization takes the key in the Desktop policy too, placed in `HKLM` on Windows.

**What happens to those developers afterward?** The app drops their API key or Console account the next time it launches. The exception is a policy that itself selects the Claude API.

**Does the Enterprise Admin Console deliver the computers' Claude Desktop configuration?** If so, update the computers to Claude Desktop v2.37337.0 or later first. Older versions stop honoring that configuration once this key is set.